**We write a lot of component tests, not just end-to-end ones. The test-writing part of Claude's Cypress plugin handles both kinds, right?**

Right. Test writing in the Cypress plugin for Claude belongs to the `cypress-author` skill, which covers E2E (end-to-end) tests and component tests alike. It creates Cypress tests, updates them and fixes them. Its description lists the kinds of requests it is meant for: asking to create tests, add tests, write tests or update tests, asking to test a particular file or component, or asking for a new spec. A request to test one of your components therefore falls within what `cypress-author` is for, just as a request for a new end-to-end spec does.